A founder who handles his own sales keeps a messy document of prompts: one for finding prospects, one for cold emails, one for thinking through a deal. He retypes them each week and wonders whether a ready-made set exists. In Claude Cowork, the Sales plugin covers that ground. It helps a user prospect, craft outreach and build deal strategy faster, and also prep for calls, manage the pipeline and write personalized messaging that moves deals forward. He adds the plugin, and it arrives with skills such as `/call-prep`, plus other deal-cycle skills. These skills are a starting point: he can customize them with his own practices. If an admin manages plugins and Sales isn't available yet, he can still prep a call with an ordinary prompt.